Measuring mail volume and response times is one use case in the design spec for the email agent demo in anthropics/claude-agent-sdk-demos, the UI State and Components Specification. Volume is kept in `volumeByDay`, `volumeByHour` and `volumeBySender`, response times in `responseTimeByContact` and `avgResponseTime`, and counts in `unreadCount` and `totalEmails`. Each email event causes `analytics-tracker-listener.ts` to update this state, and two actions filter by date range and export a report. This TypeScript example is the Email Analytics Dashboard, whose state ID is `email_analytics`.